# How to Page Through Tasks and Match Messages to Them

These steps are for a requestor, the party that sends task-augmented requests, under MCP proposal SEP-1686 (Tasks, created 2025-10-20). The proposal records the experimental tasks feature of the Model Context Protocol's `2025-11-25` specification; the draft specification relocates tasks to the `io.modelcontextprotocol/tasks` extension.

**1. Call `tasks/list`.** Its only parameter is an optional `cursor` string. The response has this shape, written as non-normative TypeScript:

```typescript
{
  tasks: Array<{
    taskId: string;
    status: TaskStatus;
    keepAlive: number | null;
    pollFrequency?: number;
    error?: string;
  }>;
  nextCursor?: string;
}
```

**2. Read each entry.** `keepAlive` is the retention duration in milliseconds, with `null` meaning unlimited. `pollFrequency`, when present, suggests a polling interval in milliseconds. `error` holds a message if the status is `failed`.

**3. Follow the cursor.** Send `nextCursor` back as `cursor` to get the next page. Stop when the field is absent, which signals that no more results remain.

**4. Handle bad input errors.** The receiver, the party that runs the tasks, MUST answer an invalid or nonexistent cursor with JSON-RPC error `-32602` (Invalid params). It MUST return that same code when `tasks/get`, `tasks/list` or `tasks/result` involves an invalid or nonexistent `taskId`.

**5. Correlate traffic by task.** Every request, response and notification associated with a task MUST carry this key in `_meta`:

```json
{
  "modelcontextprotocol.io/related-task": {
    "taskId": "786512e2-9e0d-44bd-8f29-789f320fe840"
  }
}
```

The key links each message to its originating task for the whole request lifecycle, so its `taskId` can be compared with the IDs in the `tasks` array. The rule covers the requestor's own task-related messages as well as the receiver's.